**Letting the SDK run the browser loop**

A developer who wants Claude to operate webpages without handling each tool call by hand can leave the loop to an SDK, which also runs whichever checks the developer configures. The browser-controlling code, called a driver, can come from a partner or be written from scratch in Python or TypeScript. This route to the Claude API's browser use tool is the SDK browser toolset, a beta class offered in the Python and TypeScript SDKs.